`mp-test-setup` is the testing setup skill in the Mercado Pago plugin, an integration toolkit for Claude Code listed in the Claude marketplace. The listing gives its scope as three items: test users, credentials and test cards. It is one of four skills behind the plugin's routing agent, and it sits beside `mp-integrate`, `mp-webhooks` and `mp-review`, which cover the integration wizard, webhooks, and quality and security checks respectively.